**I invited my co-writer to a Claude chat so she could pick up where I left off. Where do I give her edit rights?**

No such option exists. A Claude chat shared with specific people by email invite is view only, and edit access can't be granted. Your co-writer can read the snapshot, meaning the chat as it stood when you shared it, but she can't reply in it or continue the conversation. Copying the chat to her own account and downloading files from it are also unavailable to her.

If you carry the conversation forward yourself, you can let her read the new messages by opening the share dialog and clicking "Update shared chat."